A secret stored in a Claude Tag Bundle credential doesn't come back in responses. A `basic` credential's `username` and `password`, a bearer header's `value` and a service account `key` are all dropped from the returned `auth` object. The beta Claude Tag API, for Claude Enterprise organizations only, returns the rest of the add request's fields, plus an `id` beginning with `apc_`, `bundle_id`, the Boolean `read_only` (`true` for a read-only credential), `last_used_at`, `created_at` and `updated_at`. The object's `type` always reads `bundle_credential`.